**Q: My Claude agent's message history keeps growing. If I wanted to shrink it myself instead of using anything built in, what's the bare minimum I'd have to write?**

Three steps. The technique is called compaction, which means replacing a long conversation with a summary of it.

1. Render the conversation to a plain-text transcript.
2. Send that transcript to the model and ask for a summary.
3. Replace the old messages with a fresh message list that contains only the summary.

The agent then continues from the summary. The exact wording and the specific sequence of earlier actions are lost, specific numbers may be dropped, and the summarizing call costs inference. The Claude API also has a tested native version, the `compact_20260112` context edit (beta `compact-2026-01-12`), which adds automatic triggering and correct tool-use pairing.